Every commit to a robotics lab's Git marketplace repository triggers a check of its contents. During a hack day, thirty commits land in one minute and most of the checks are refused, although the lab makes few other calls.

The Plugins API, available to Claude Enterprise organizations, applies three limits per organization:

| Requests | Limit per minute |
| --- | --- |
| Reads: every `GET` endpoint and marketplace validation | 300 |
| Writes | 60 |
| Marketplace validation, across both of its endpoints | 10 |

Writes are creating a plugin or version, changing the served version, deleting, setting or removing an installation setting, and updating a marketplace.

The lab hit the validation limit, which applies in addition to the read limit. Both are checked before the request body is read. The lab can queue its checks so that no more than 10 go out each minute.